The Claude Code analytics dashboard and analytics API give an organization visibility into Claude Code usage. With a Claude subscription (a claude.ai sign-in), the dashboard comes with the Team and Enterprise plans, while the API is limited to Enterprise. The Anthropic Console offers the dashboard and the API only, because contribution metrics require a claude.ai Team or Enterprise organization. Neither tool is available on Amazon Bedrock, Claude Platform on AWS, Google Cloud (Anthropic managed), Google Cloud (Google managed), or Microsoft Foundry.